`ant apply` walks the directory it is given, which makes the working directory matter for the webhook demo in anthropics/claude-quickstarts. The demo's README warns readers to run this command from `webhook-demo/` and not from the parent directory, `self-hosted-sandboxes/`:

```sh
ant apply .
```

Run from the parent, it would also create the agents and environments that `docker/`, `docker-memory/`, `archil/` and `openshell/` declare.